**Python SDK: list plugin marketplaces, then fetch one by ID. Do I write the paging loop?**

No paging loop is needed. With the Claude Enterprise Plugins API, iterating over the result of `list()` fetches further pages automatically. To get a single marketplace, call `retrieve()`, which maps to `GET /v1/organizations/plugin_marketplaces/{marketplace_id}`. Both calls need an Enterprise Admin API key with the `read:plugins` scope.

```python
client = anthropic.Anthropic()

marketplaces = client.organization.plugin_marketplaces.list(owner_type="organization")
for marketplace in marketplaces:
    print(f"{marketplace.id}: {marketplace.name}")

marketplace = client.organization.plugin_marketplaces.retrieve(
    "marketplace_01Lp8uM5qS1yG6tV3aW4kQ7r"
)
print(f"name: {marketplace.name}")
```

The `owner_type="organization"` argument restricts the list to marketplaces that the organization owns, leaving out members' personal ones.